`query()` in the Python Agent SDK creates a new session by default, handles a single exchange with Claude Code, and manages the connection automatically. `ClaudeSDKClient`, the SDK's other interface, differs on all three points. It reuses the same session, it supports multiple exchanges in the same context, and it gives the developer manual control of the connection.